**Where the `/skills` menu saves its choices**

The `/skills` menu in Claude Code writes to `.claude/settings.local.json`, the local settings file. What it stores there are `skillOverrides` values, which hide or collapse a skill without editing its `SKILL.md`. The `skillOverrides` key is valid in user, project, and managed settings as well, but the menu's destination is the local file. An entry has this shape:

```json
{
  "skillOverrides": {
    "deploy": "off"
  }
}
```